**A conversation about connecting a company-run Git server**

*Priya administers a self-hosted Claude Managed Agents server. Tomas wants agents to work on code stored at `git.example.com`.*

**Tomas:** We don't use GitHub. Is that a blocker?

**Priya:** No. At session creation you add a `github_repository` resource with the HTTPS URL and an access token, and that type works for any host I allow. The "Accessing GitHub" requests, including token rotation, run on our server too.

**Tomas:** What's involved on your side?

**Priya:** Four steps. I list the host and pushable branches in the settings file, deal with the private address if the name resolves to one, trust the host's certificate authority if it's private, and apply the change.

**Tomas:** It does resolve to a private address.

**Priya:** Then who controls its DNS records? If we do, the name goes in `git.allowed_hostnames` and also in `git.private_hostnames`, with no port in that second entry.

**Tomas:** And if someone else runs them?

**Priya:** I skip `git.private_hostnames` and allow the host's IP address instead. Your repository URLs would need the IP address as well.

**Tomas:** Our outbound traffic goes through the proxy, so routing is covered.

**Priya:** It isn't. Git traffic doesn't use `HTTPS_PROXY`. The server connects directly to the host, so the network must allow that path.

**Tomas:** Anything for me to do?

**Priya:** Two things. Protect important branches on the Git host, because agents can force push to any branch I allow and only the host can block it. And check who can commit, since committers can instruct the agent through `.claude/skills`.